A self-hosted Agent Proxy is the proxy through which Claude Tag sessions in a self-hosted environment use the connectors an admin adds. Claude Tag is Claude working in Slack, and self-hosted sessions run on runners inside your network. The proxy can add a credential to a session's request from three sources: its own secrets file, its own cloud identity on AWS or Google Cloud, or credentials saved in your organization's settings.